Anthropic's article "Common workflow patterns for AI agents—and when to use them" (March 5, 2026) recommends trying a task as a single agent call before choosing any workflow pattern. If that call meets the quality bar, the work is done and no workflow is needed. If it does not, the place where it falls short shows which of the patterns (sequential, parallel or evaluator-optimizer) to reach for.